`claude plugin list`, in its human-readable form, groups Claude Code plugins by how each one loads. The headings are:

- `Installed plugins:` for plugins installed from a marketplace
- `Session-only plugins (--plugin-dir / --plugin-url):` for plugins those flags load in the same command
- `Skills-directory plugins (.claude/skills/*):` for plugins found in a skills directory
- `Synced from claude.ai` for plugins synced from your claude.ai account
- `Built-in plugins:` for plugins built into Claude Code, a group that requires v2.1.332 or later

```bash
claude plugin list
```